A Zoom App opened outside the Zoom client can show a preview message when the Zoom Apps SDK's `config()` call throws. Placing that call in try/catch lets the catch block switch to this fallback:

```javascript
function showDemoMode() {
  document.body.innerHTML = '<h1>Preview Mode</h1><p>Open this app inside Zoom to use.</p>';
}
```

For a page that loads the SDK from the CDN, a second safeguard applies: `init()` runs on `DOMContentLoaded`, and a 3-second timeout calls the same fallback if the SDK object is missing. Both safeguards appear in the quick start of the Zoom plugin's `zoom-apps-sdk` skill.